Cmd+Shift+7, Cmd+Shift+8, and Cmd+Shift+9 are the three list shortcuts in Claude Docs on Mac. In order, they make a numbered list, a bulleted list, and a checklist. The Windows versions are Ctrl+Shift+7, Ctrl+Shift+8, and Ctrl+Shift+9. On a checklist line, Cmd+Return (Ctrl+Enter on Windows) checks the item or unchecks it.